Captioning, tagging and alt-text workers for a stock-photo marketplace each have their own Kubernetes service account in the namespace `inference`. The developer wonders whether one entry on the Anthropic side could cover all three. With Workload Identity Federation (WIF) on the Claude API, it can: a federation rule whose `subject_prefix` ends in `*` does a prefix match against the token's `sub` claim.

```json
"match": {
  "subject_prefix": "system:serviceaccount:inference:*",
  "audience": "https://api.anthropic.com"
}
```

This value accepts any service account in `inference`, not only the three workers. It is appropriate only when all service accounts in that namespace are meant to map to one and the same Anthropic service account. If the namespace also hosts something unrelated, such as a thumbnail resizer, the developer should use full names like `system:serviceaccount:inference:inference-worker`.